# Questions about starting and resuming Code Mode sessions in Claude Code

Code Mode is an experimental Claude Code feature, enabled by setting `CLAUDE_CODE_EXPERIMENTAL_CODE_MODE` to `1`, in which Claude writes JavaScript to make several tool calls in one step.

**Does Claude Code ask before turning it on?**
Yes, before your first Code Mode session. Choose **Yes, turn on Code Mode**.

**How can I tell that it's active?**
This line appears near the top of the session:

```text
Code Mode (experimental) is on · this session can be resumed only with Code Mode on
```

**What does the second half of that line require?**
The variable must still be `1` when you run `claude --continue` or `claude --resume`. If Code Mode is off, Claude Code refuses to resume the session. On macOS, Linux or WSL:

```bash
CLAUDE_CODE_EXPERIMENTAL_CODE_MODE=1 claude --resume
```

**Can I bring an ordinary session into Code Mode by resuming it with the variable set?**
No. A session that started without Code Mode resumes without it, even when the variable is set.

**What if my administrator blocks Code Mode while I'm working?**
An organization blocks the feature by setting the variable to `0` in managed settings. Your current Code Mode session continues until you exit or restart Claude Code. After that, you start without Code Mode.

**Can I reopen my earlier Code Mode sessions after such a block?**
Not while the `0` is in place. Resuming them needs Code Mode on, and the block keeps it off.